The emerging agent architecture, as Anthropic describes it in its article on Agent Skills, combines four layers. The agent loop is the core reasoning system that decides what to do next. The agent runtime is the execution environment, with code and a filesystem. MCP servers are connections to external tools and data sources. The skills library holds domain expertise and procedural knowledge. Anthropic summarizes the roles as "the loop reasons, the runtime executes, MCP connects, and skills guide," and says the separation allows each piece to evolve independently.